**Q: Edited a cookbook in claude-for-legal. What should I run before I push?**

A: Run the cookbook test script that Anthropic's Claude for Legal repository asks contributors to use before pushing:

```
bash scripts/test-cookbooks.sh
```

The script does two things. It dry-runs every managed-agent cookbook in the repository, including the ones you did not touch, and it lints orchestrator tool scope. The cookbooks live under `managed-agent-cookbooks/<name>/` and cover scheduled workflows such as the renewal watcher, docket watcher, regulatory feed monitor, diligence grid and launch radar.